A tech lead at a logistics company has approval to port a large codebase to another language, and her team is asking what they can begin today. She needs to know which files to move first, and nobody has that list.

The Claude Code Migration Kit, in the GitHub repository anthropics/code-migration-kit-with-claude-code, covers this with the prompt `prompts/01-dependency-map.md`. It is Step 1 of a migration, it has no prerequisites, and it can start immediately. The prompt has Claude build the dependency map, the file that orders all the work, before anything is migrated. The map is written for the agents that will read it. Two later artifacts draw on it: the work manifest and the package map in the migration's rulebook. The kit is reference code and is not actively maintained.